Tracer provider registration has a timing rule in OpenTelemetry setups for the Anthropic TypeScript SDK: it comes before the first SDK call that should be traced. The global form of that registration is `trace.setGlobalTracerProvider(provider)`, where `trace` comes from `@opentelemetry/api` and `provider` is a `TracerProvider` from `@opentelemetry/sdk-trace`.

```typescript
trace.setGlobalTracerProvider(provider); // first

const client = new Anthropic();
await client.messages.create({           // then the traced call
  model: "claude-opus-5-6",
  max_tokens: 1024,
  messages: [{ role: "user", content: "Hello, Claude" }],
});
```